**Q: Since Claude Mythos 5.2 is a gated model, I assume it's only reachable directly through Anthropic and not through our cloud provider. Right?**

That assumption is wrong. The gate applies to your organization, which must be verified through one of Anthropic's verification programs. The model itself is offered on five platforms:

- Claude API
- Amazon Bedrock (bedrock-runtime)
- Claude Models on Google Cloud (Google managed)
- Claude Models on Google Cloud (Anthropic managed)
- Microsoft Foundry

So a verified organization that builds on Amazon, Google or Microsoft infrastructure has a route to Claude Mythos 5.2 there. Google Cloud counts twice because it has two separate offerings, one managed by Google and one managed by Anthropic.